"Claude and Sol the Trophy Tomato" is a session from Code with Claude. It describes a project in which Claude was responsible for keeping a tomato plant alive. According to the session's description, Claude kept the plant alive for 100 days, and it did so with zero human intervention. Both the 100-day figure and the absence of human intervention are claims made in that description.